A product designer named Tomás wants to adjust how Claude acts in #design-crit, but the channel has been busy with human chatter all week. He keeps scrolling back through Slack, hunting for an old reply from Claude, because he remembers a settings link at the bottom of those replies.

He can stop scrolling. With Claude Tag, Claude in Slack, he can ask for the link by sending this message in the channel:

```text
@Claude !configure
```

Claude replies with a link to the channel's Configure page, where you tailor how Claude behaves in that channel. It is the same page that the **Configure** link in the footer of any Claude reply opens, so both routes lead to identical settings. Tomás needs to be signed in to his Claude organization on claude.ai to make edits, and an admin can make the page read-only for members.